**Debugging: `.fallbacks(BetaFallbacksParam::Default)` is on my Rust params and I call the beta client, yet my outgoing Claude request has no beta header. SDK bug?**

No, that is how the Claude API Rust SDK works. It does not look at which fields you set and derive a header from them, so `.fallbacks(...)` fills in the field and does nothing more. Each beta feature needs its own `add_beta()` call on the params with that feature's beta name. For server-side refusal fallbacks, the fix is one line:

```rust
use anthropic::types::beta::messages::{BetaFallbacksParam, BetaMessageParam, MessageCreateParams};

let params = MessageCreateParams::new("claude-opus-5-6", [BetaMessageParam::user("Draft a haiku")], 16000)
    .fallbacks(BetaFallbacksParam::Default)
    .add_beta("server-side-fallback-2026-07-01");
```

The rule covers every beta field in `anthropic::types::beta::messages`, so check any other beta setter in your code for a matching `add_beta()`.